**My task relies on local MCP servers and files that exist only on my workstation. Doesn't using the phone app mean everything moves to the cloud?**

It doesn't have to. Remote Control links the Claude mobile app to a Claude Code session that runs on your own computer. Code executes there and filesystem access stays there, while the phone is only where you drive the session from. That makes it the right pick whenever the work depends on your local filesystem, your tools, or your MCP servers. Two conditions apply: you need a claude.ai account, and the machine has to stay on with Claude Code or the Desktop app running.